**What is the parent of a tool call's span?**

*Building a trace viewer for Claude Managed Agents (beta) sessions with async tools. When the API runs a call, what does its OpenTelemetry span nest under? The script that made it?*

It nests under the turn span. The span of a call that the API runs is a child of the turn span in which that call runs. The script can't be the parent, because scripts have no span at all.

Keep in mind what a turn span measures: a single period of the `running` status. A turn that goes idle at `requires_action` produces more than one turn span, so calls from one turn can end up under different parents, depending on the period in which each call runs.